The sales plugin that Arjun installed in Claude is close to what his team needs, but its approach doesn't match how they qualify leads. He has been correcting the output at the start of every task.

Arjun can tailor the plugin itself in Claude Cowork, with Claude helping him make the changes:

1. While viewing the installed plugin, he clicks "Customize" in the upper right corner.
2. A new Cowork task opens, containing a prompt that asks Claude to customize the plugin he chose.
3. He clicks "Let's go" to begin working with Claude.

From there, he and Claude adjust the plugin's skills and its connectors (the links to outside services) so that they match the way he works. This customization flow takes place in Cowork and applies to a plugin that is already installed.